**Does a fixed thinking budget work on every Claude model and cloud?**

*I'm new to Claude Platform. Can I set a token budget for reasoning no matter which model or provider I pick?*

No. That feature is extended thinking, where a Messages API request sets `thinking.type` to `"enabled"` and supplies `budget_tokens`. Only select models accept it. Where it is supported, each model carries one of two statuses: available or deprecated. The model list also changes by platform, so check the model and the platform together. For example, Claude Opus 4.5 has it available on the Claude API, while Microsoft Foundry hosted on Azure offers it on Claude Haiku 4.5 alone. Claude 4.7 and later models reject such requests with a 400 error.